**How Claude Code Finds and Labels Plugin Commands**

The plugin-dev plugin in Anthropic's `anthropics/claude-plugins-official` repository contains a command-development skill, and that skill's plugin-features reference describes how slash commands bundled in a Claude Code plugin become available. Each such command is a Markdown file, and the files belong in a directory named `commands/`, placed at the top of the plugin next to the `plugin.json` manifest.

Claude Code discovers these files automatically when the plugin loads. The author does not register them by hand. The filename supplies the command name, and `/help` lists the command with a label that identifies its plugin. A file at `plugin-name/commands/foo.md` appears as `/foo (plugin:plugin-name)`, and a neighboring `bar.md` appears as `/bar (plugin:plugin-name)`.

Subdirectories add one more level to the label. When a command file sits in a folder under `commands/`, the folder's name becomes a namespace, and `/help` shows it in the form "(plugin:plugin-name:namespace)". The reference illustrates this with two folders:

| File under `plugin-name/` | Listing |
|---|---|
| `commands/review/security.md` | `/security (plugin:plugin-name:review)` |
| `commands/review/style.md` | `/style (plugin:plugin-name:review)` |
| `commands/deploy/staging.md` | `/staging (plugin:plugin-name:deploy)` |
| `commands/deploy/prod.md` | `/prod (plugin:plugin-name:deploy)` |

In every row the command name still comes from the file, while the folder appears in the parenthetical label. Namespaces exist to group related commands logically, and the reference recommends them once a plugin has 5 or more commands.